A clinical researcher at a small device company has spent an afternoon in Claude Code drafting a trial protocol in pieces and now has three separate markdown files. She wants one document to hand to her medical director. The clinical-trial-protocol skill, part of the healthcare plugin in Anthropic's GitHub repository anthropics/healthcare, covers this in its last step. Step 5, "Concatenate Final Protocol", defined in `references/05-concatenate-protocol.md`, is the final assembly step: it joins the files that Steps 2, 3 and 4 produced into a single, complete protocol markdown file. No new text is written at this point, because all the protocol content was generated in those earlier steps. The researcher ends up with `waypoints/protocol_complete.md`, a draft that still needs expert review.